**My teammate and I both got "Effort 'xhigh' isn't available with thinking turned off" in Claude Code, but the advice at the end differs. Different bugs?**

It's one error, and Claude Code tailors the hint after the `·` to the kind of session. A non-interactive session suggests `use --effort high (or the effortLevel setting)`. A session run by the Claude Desktop app says `you can lower effort to High`. Another form reads `run /effort high to continue, or turn thinking back on (unset MAX_THINKING_TOKENS=0)`.

The cause is identical in each case: extended thinking is off while the effort level is above `high`, and the model doesn't accept that pairing. Lowering effort to `high` or below resolves it, and so does turning thinking back on.